# `file_upload` and `javascript_exec` side by side

Of the four members that Claude's browser use tool (`browser_toolset_20260801`) leaves disabled by default, two are off for the same reason: `file_upload` and `javascript_exec` enlarge what a manipulated page could make Claude do. The other pair, `read_console` and `read_network`, has a different rationale. Some browser automation stacks can't produce those logs, and the logs bring more page-controlled content to Claude.

The executor in the table is the application code that runs each call in your browser.

| | `file_upload` | `javascript_exec` |
| --- | --- | --- |
| Action | Sets files on an `<input type="file">` element directly | Runs Claude's code in the page's context |
| Main input | A reference target such as `{"type": "ref", "ref": "ref_12"}`, plus the files | `text` holding an expression |
| What is exposed | Files the executor can read | The page's cookies, storage and same-origin requests |
| Precondition | A dedicated, allowlisted upload directory holding only the task's files | A session with no credentials in it |

**Uploading.** Setting the element directly is more reliable than steering a native file chooser, and the call needs the element's identity, so coordinates aren't accepted as a target. The danger lies in the paths, which Claude writes with untrusted pages in front of it. Resolve symlinks and `..` segments in each one, and reject whatever falls outside the upload directory.

**Scripting.** Claude supplies an expression such as `document.title`, without a `return` statement, and the executor sends back the last expression's value as text. The code holds the page's full privileges. Besides keeping credentials out of the session, leave the domain allowlist in force, regard the returned value as untrusted input, and record the code that Claude emits in a log.